**Q: Seeing ":memory-and-unsafe" in coverage.prunedBuckets from a Claude Security scan. Meaning?**

In the Claude Security plugin for Claude Code, each entry there is a group's (or component's) name followed by `:memory-and-unsafe`, the research lens that group went without. None of its researchers was asked about memory-safety bugs. The workflow decided this from the language alone, before briefing them, because it took the code to be all in managed languages. It used the changed files' extensions on a changes or commit scan and the inventory's language on a codebase scan. The plugin's report spec allows only that reason in the report. It forbids adding that the lens does not apply to such code, or describing the prune as something the researchers or the panel did. A group with no entry kept the lens.